A property-management company screens maintenance reports with a Claude API agent that looks up building records through tools. An engineer proposes loading all the records in advance and sending each report as one offline request. Her manager asks what this would save and what it might cost in quality.

The proposal flattens a tool loop into a single batch processing request. In the worked example in Anthropic's cookbook, the flattened version ran at roughly half the cost of the interactive configuration. It also held its pass rate less firmly.

Flattening is an architecture decision, not a parameter to switch on, because it changes how the model reasons. The cookbook figure is directional and comes from a different workload. The engineer should run both designs against the company's own evaluation set, compare cost per completed task, and then keep or revert the change.